# Five misconceptions about Claude Opus 4.8

**"Its interfaces come out in a different style each time."** Claude Opus 4.8 has strong design instincts and one consistent default. Backgrounds are warm cream or off-white near `#F4F1EA`, and the accent is terracotta or amber. Display type is serif (Fraunces, Playfair, Georgia), with italic word-accents.

**"Telling it to avoid cream will give me varied designs."** A generic instruction such as "don't use cream" tends to trade the default for another fixed palette. So does "make it clean and minimal." An explicit spec is reliable, since Claude Opus 4.8 follows one precisely.

**"A long agent run stays silent unless I schedule summaries."** Over long agentic traces, meaning extended sequences of reasoning and tool calls, Claude Opus 4.8 provides more regular and higher-quality updates to the user. A prompt rule like "After every 3 tool calls, summarize progress" is worth removing as a trial.

**"Reading prompts literally is purely a weakness."** Claude Opus 4.8 does not infer requests that were never made, and the upside is precision with less thrash. Pipelines that want predictable behavior, structured extraction jobs and carefully tuned API prompts generally do better for it.

**"Few subagents means delegation can't be increased."** Subagents are helper agents that the model starts for pieces of a task. Spawning fewer of them is only the default tendency of Claude Opus 4.8, and prompting changes it. Say when subagents are desirable. In a coding agent, one line can read "Spawn multiple subagents in the same turn when fanning out across items or reading multiple files." A companion line should rule out spawning for work the model can finish directly in a single response, for example refactoring a function it can already see.